Before recommending a finance add-on for Claude to the analysts he supports, an operations manager at an investment firm has to write down what comes in the package. He has been asked about Earnings Reviewer, a plugin in the Claude marketplace.

The plugin's listing, under "What's included", names six skills:

- audit-xls, which audits spreadsheets
- earnings-analysis, which creates earnings update reports
- earnings-preview, which builds pre-earnings analysis
- model-update, which updates financial models with new data
- morning-note, which drafts morning meeting notes
- xlsx-author, which produces a .xlsx file on disk

One more item appears in a separate group: a component named earnings-reviewer, which processes an earnings event end to end. His inventory therefore has seven entries, the six skills for individual tasks and the earnings-reviewer component that shares the plugin's name.